# Troubleshooting: a chat update shows IP address 0.0.0.0 and user agent UNKNOWN

**Applies to:** `claude_chat_updated` activities in the Claude Compliance API feed (GET `/v1/compliance/activities`).

**Symptom.** An activity for a renamed chat lists the chat's owner as actor, but the IP address reads `0.0.0.0` and the user agent reads `UNKNOWN`.

**Background.** The `claude_chat_updated` type is recorded when a chat's metadata, such as its name or its model, is updated. It identifies the conversation in `claude_chat_id`, may give the containing project in `claude_project_id` (optional and nullable, with values like "claude_proj_01HX..."), and may include `acted_through`, which names the software known to have made the update on the actor's behalf.

**Cause.** Check `acted_through`. A value of `claude_tool` means the chat was renamed through Claude's built-in tool for renaming chats. For such renames the actor is the chat's owner, and `0.0.0.0` and `UNKNOWN` are placeholders. They do not describe a real network address or client.

**What the value leaves open.** Seeing `claude_tool` tells you how the rename was carried out. It does not show whether the owner asked for the new name or approved it.

**A related misreading.** Outside tool renames the field is omitted, and it is tempting to read a missing `acted_through` as proof that a person typed the change. Its absence does not show that a person made the update, so a report should treat those records as having no known tool.

**Parser errors.** The field's defined values are `claude_tool`, `unspecified` and null. Values may be added over time, so a parser that rejects any other string can fail later and should pass unfamiliar values through.